**Q: I'm new to cost tracking in Claude Enterprise. People keep saying "tag" and "value" as if they're different things. Are they?**

Yes, a Claude project tag has two pieces. The tag is the category you report on, like `cost_code` or `client_matter`. The value is the code itself, like `CC-1042`. A project might therefore carry the tag `cost_code` with the value `CC-1042`.

Two limits apply. Each tag holds one value per project, so one project can't have two `cost_code` values, and a project can have up to 16 tags.

Tag names and values are visible to all users in your organization, so keep sensitive information out of both.